**I'm a first-year associate. If Paxton Legal Research turns up a case in Claude and shows its citation relationships, I assume I still have to confirm it's good law myself?**

You assume correctly. Paxton's listing for the connector says that legal research requires professional review, and it spells out the limit: "Search results and citation relationships do not establish that an authority is controlling, current, or sufficient for a legal proposition." A case appearing in your results therefore settles none of those three questions, and neither do its citation relationships to other cases. Paxton Legal Research lets you open source links and retrieve the full text in Claude, and the listing advises following the citations to review the source yourself.